**A schema that works on Claude Opus 5.5 but returns 400 on Claude Opus 5.6**

When a schema passes on Claude Opus 5.5 and produces a 400 error on Claude Opus 5.6, one likely cause is a keyword from outside JSON Schema. The newer model rejects most such keywords in requests that use strict tool use or structured outputs. The fix is to go through the schema and delete or substitute the nonstandard entries, and `nullable` is one keyword to look for.